Two different faults produce the same symptom on self-hosted Claude Managed Agents under Docker Compose (development only): a tool call that hangs without finishing. In one case, nothing is polling the session's environment for work. In the other, the workers that run sandbox containers are running, but all 10 already belong to other sessions. For the first, read the workers' output with `docker compose logs sandbox`. The second is confirmed when `docker ps --filter label=cma-server.sandbox` returns 10 containers.